# Claude Desktop FAQ: changes that everyday users noticed

**Why did Cmd+. stop hiding the sidebar?**
Claude Desktop v2.9939.2 (2026-09-24) removed that shortcut, along with Ctrl+., its equivalent on Windows and Linux. Press Cmd+B on a Mac, or Ctrl+B on Windows and Linux, to show or hide the sidebar.

**Can a chat start a Google Doc for me?**
Yes, if Google Drive is connected. Version 2.16120.0 (2026-09-29) added the option to create a Google Doc, Sheet or Slides deck from the Output picker of a new chat.

**My Mac runs macOS 13. Where did computer use go?**
Version 2.19675.0 (2026-10-01) removed computer use on macOS 13 and earlier, where its screenshots could never be taken. It requires macOS 14 or later. The Computer use section in Settings stays visible and explains why the feature is unavailable.

**My organization runs a third-party (3P) deployment. Can Chat read my project's folders?**
Version 2.19675.1 (2026-10-05) added read-only access in Chat, for 3P deployments, to folders that you add to a project after that update.

**I added my folder last month, and Chat can't use it. What do I do?**
A folder added before v2.19675.1 needs two steps: add it to the project again, then start a new chat. The access that Chat receives is read-only.